**I read that Claude API refusals can name a model to try next, but mine never do. Am I missing a setting?**

The field you're after is `recommended_model`, which sits in the refusal's `stop_details` object. It is present only on requests that set `fallbacks`, so if your requests leave `fallbacks` out, their refusals (200 responses with `stop_reason: "refusal"`) won't include it.

Once you do receive it, read it as a hint rather than a promise. The request might not be valid for the recommended model, so your retry path has to cope with the resent request being unacceptable there. Your code should also handle refusals where the field is absent.